Two styles of Claude model identifier can appear in code: a dated ID like `claude-sonnet-4-5-20250929`, which carries a date at the end, and a non-dated alias like `claude-sonnet-5-5`, which does not. When reviewing a pull request, Claude is to suggest the alias and never the dated form. That preference is set by the Claude Cookbooks `model-check` command in `.claude/commands/model-check.md`.